Git repositories, as a feature of self-hosted Claude Managed Agents, let a session begin with your repository already cloned into its sandbox. From there the agent can read the code and push changes. The feature suits code review, questions about a codebase, and work that should end up on a branch for your team to review. Files that aren't part of a repository use a different route: moving data in and out of a session.